Kenji has checked out the `anthropics/claude-code` repository to study the plugin that loads `AGENTS.md` files. He wants to find its entry point, run its tests and try his local copy with a chosen mode.

The plugin is the agents-md mod, in `mods/agents-md`. Its module is `hooks/register.ts`, and everything under `hooks/` is its parts, which import only `claude-code` and one another. The `tests/` folder runs under `claude plugin test` given the mod's folder, and `--plugin-dir` runs the mod from source:

```
claude plugin test mods/agents-md
claude --plugin-dir mods/agents-md
```

Run from the folder, the settings entry is keyed `"agents-md"` instead of the built-in's `"agents-md@builtin"`:

```json
{
  "pluginConfigs": {
    "agents-md": {
      "options": { "instructionFiles": "claude-md-and-agents-md" }
    }
  }
}
```